Claude can make formatting errors when it generates slides in Claude.ai, so the prompt should address them explicitly. The user tells Claude to check for mistakes, asks it to verify that no text or elements overlap, and asks it to use appropriate font sizes so that slides don't become overcrowded. Claude Academy's "Turn research into presentations" use case gives this advice as a way to prevent formatting issues.